Who a Claude Code slash command is meant for decides where its file is stored. A command to be shared with teammates is a project command and belongs in `.claude/commands/`. One kept for an individual's own use is a personal command, stored under the home directory in `~/.claude/commands/`. A command that is part of a plugin sits in `plugin-name/commands/`. These three locations (project, personal and plugin) come from the quick reference of the command-development skill in the plugin-dev toolkit.